**Q: We spun up a workspace for a new team in Claude Console. What's the Python for putting someone in it and then checking who's there?**

The Admin API keeps both operations under `client.organization.workspaces.members`. `add` takes the workspace ID, a `user_id` and a `workspace_role`, and `list` takes the workspace ID and returns members that each have a `user_id` and `workspace_role`.

```python
client = anthropic.Anthropic()

client.organization.workspaces.members.add(
    "wrkspc_01JwQvzr7rXLA5AGx3HKfFUJ",
    user_id="user_01WxYzAbCdEfGhJkMnPqRsTu",
    workspace_role="workspace_developer",
)

members = client.organization.workspaces.members.list(
    "wrkspc_01JwQvzr7rXLA5AGx3HKfFUJ", limit=10
)

for member in members:
    print(f"{member.user_id}: {member.workspace_role}")
```

Mind the credential before adding anyone: in a Claude Console organization, that call goes out with an `org:admin` access token from `ANTHROPIC_AUTH_TOKEN`. Unset `ANTHROPIC_API_KEY` beforehand, or the SDK sends the key. Iterating over the list fetches more pages automatically.